A logistics company's engineering lead runs an agent that handles shipment exceptions, and she wants it to improve with use. Before her team commits to a design, she would like to hear how an agent's retained knowledge can be structured and what would let the agent learn on its own.

The Code with Claude session on memory and dreaming addresses that question for Claude Managed Agents. It names two things, memory and dreaming, as what turns Claude Managed Agents into self-learning systems. Dreaming, in the session's description, verifies and enriches memory between sessions. The talk also walks through design considerations for memory architectures, the part closest to the decision in front of her team. The session's page is at https://claude.com/code-with-claude/session/tyo-memory-and-dreaming.